**Questions and answers: the Workspace data retention setting in the Claude Console**

These answers concern organizations on the Claude API that use zero data retention (ZDR) and can turn on 30-day retention for a single Workspace.

*I'm a member of the Workspace and can see the retention setting. Why can't I edit it?*
Changing it takes the Admin, Owner, or Primary Owner role in the organization. Members of the Workspace who hold any other role get a view of the setting without the ability to change it.

*Once retention is on, what is kept, and for how long?*
The Workspace's Inputs, Outputs, and other data are retained for 30 days by default.

*Can Anthropic look at that data?*
Anthropic may access it for safety and security purposes.

*Does this setting govern my Batch API jobs, Files API uploads, or Claude Managed Agents sessions?*
No. Its scope is API requests and responses from the Workspace. The Batch API, the Files API, and Claude Managed Agents sessions are examples of features that have to store data to function, and the setting doesn't cover such features.

*Can retention be switched off later?*
Yes, from the **Data retention** page at platform.claude.com/settings/privacy, with one exception and one side effect. The exception is a Workspace that uses customer-managed encryption keys, where retention can't be turned off. The side effect concerns programs: when a program on the Workspace requires retention, turning retention off removes that program from it.